**Three configuration controls from Claude Code 1.0.61**

Stopping Claude Code from connecting to an IDE automatically became possible on July 25, 2025, in version 1.0.61, by setting `CLAUDE_CODE_AUTO_CONNECT_IDE=false`. That release also offered a way to wrap the shell commands Claude Code runs, whether Claude or the user supplied them, through `CLAUDE_CODE_SHELL_PREFIX`. For reading settings out of a JSON file, it introduced a flag named `--settings`.